**Q: I saw something on Claude Academy aimed at scientists. What is it, how long is it, and do I get a certificate at the end?**

You are thinking of AI Fluency for Scientists, a Claude Academy course currently in beta. It is a structured program that teaches you how to approach your scientific work in an AI-fluent way. The course has 40 lessons and takes about 3 hours in total. It does not offer a completion badge, so don't take it expecting that kind of credential. What you leave with is practical material made in Claude: a workspace that knows your research, a weekly paper-finding agent, and a five-task benchmark for judging new models.